At a ski-resort booking company, the live snow-report writer and an experimental copy of it share one IAM role. The developer labels each token request with a tag and wishes that label could decide who reaches Claude.

It can. Under Workload Identity Federation, a federation rule normally matches an AWS STS token on the role ARN in `sub` and on the audience. A token from `GetWebIdentityToken` also carries a claim named `https://sts.amazonaws.com/`, which contains:

- `aws_account`
- `org_id`
- `principal_id`
- any `request_tags` that the caller passed

For finer control, the rule can match on these values with a `condition` written in Common Expression Language (CEL). The developer keeps matching on the role ARN and the audience `https://api.anthropic.com`, and adds a `condition` on `request_tags` so that the rule for Claude API access tells the two jobs apart.